**Q: I've done plenty of OAuth with client secrets. How does my app authenticate when it redeems a Claude Linked billing code?**

With a client assertion. In this Claude Platform OAuth beta, you POST JSON to `https://auth.claude.com/v1/oauth/token` within the code's 5-minute lifetime. The `redirect_uri` must be the one from your pushed authorization request, and `code_verifier` is the PKCE secret you stored when the approval started. No SDK covers `auth.claude.com`, so this Python uses `httpx2`, which comes with the Anthropic SDK, and reads the assertion from the file named in `CLIENT_ASSERTION_FILE`. Here `params` holds the callback's parameters:

```python
assertion_file = Path(os.environ["CLIENT_ASSERTION_FILE"])

response = httpx2.post(
    "https://auth.claude.com/v1/oauth/token",
    json={
        "grant_type": "authorization_code",
        "code": params["code"],
        "code_verifier": code_verifier,
        "redirect_uri": "https://app.example.com/claude/billing/callback",
        "client_id": "clid_01ABcDeFgHiJkLmNoPqRsTuV",
        "client_assertion_type": "urn:ietf:params:oauth:client-assertion-type:jwt-bearer",
        "client_assertion": assertion_file.read_text().strip(),
    },
    timeout=10,
)
```